# Design note: special cases for mid-conversation instructions

Our agent calls the Claude API with Claude Opus 5.6 and Claude Sonnet 5.6. Both have preserved thinking, which means that editing previously sent content can invalidate Claude's earlier thinking. We therefore append instructions. A lasting operator instruction goes in a `role: "system"` message on a model that accepts system messages. Four cases get separate handling.

**Reminders for one turn.** Deleting an ordinary system message would make the thinking after it invalid, so we can't add a reminder and strip it on the next request. A reminder meant for one turn is sent as a system message that clears itself.

**User input during a tool loop.** A tool loop is the stretch in which Claude calls tools and our code returns results. If the user types something like "skip the slow tests" during that stretch, the words are added to the user message. They don't become a system message, which Claude would treat as coming from the operator.

**Notes after tool results on Claude Opus 5.6.** A decision or handoff note that follows tool results opens with a line introducing it. Without that line, Claude Opus 5.6 might ignore the note. Our handoff template therefore always begins with the introductory line.

**Number-only questions on Claude Sonnet 5.6.** When a question asks for nothing but a number, our instruction appears ahead of the question, inside the user message. Otherwise Claude Sonnet 5.6 might miscalculate. The message follows this order:

```json
{
  "role": "user",
  "content": [
    { "type": "text", "text": "Use the figures from the latest test run." },
    { "type": "text", "text": "How many tests failed in total? Reply with only the number." }
  ]
}
```